**My loop handles custom tools, so why do built-in and MCP calls stay paused?**

*Claude Managed Agents, TypeScript. I branch on `agent.custom_tool_use` and approvals work there, but other tool calls just wait.*

Those calls arrive as different event types: `agent.tool_use` for built-in tools and `agent.mcp_tool_use` for MCP tools. A loop that handles only custom tool events never answers them. Add a branch to your `switch (event.type)` that sends `user.tool_confirmation` when the permission is `ask`:

```typescript
case "agent.tool_use":
case "agent.mcp_tool_use":
  if (event.evaluated_permission === "ask") {
    await client.beta.sessions.events.send(session.id, {
      events: [
        {
          type: "user.tool_confirmation",
          tool_use_id: event.id,
          result: (await approve(event)) ? "allow" : "deny",
        },
      ],
    });
  }
  break;
```

You write `approve()`: ask a person or apply your own rule, and deny when nobody is watching the run.